Students who can improve an essay at low stakes before turning it in give their teachers higher-quality essays to grade, according to MagicSchool founder Adeel Khan. The process behind his claim begins with a teacher setting custom assessment criteria for an assignment. A student uploads a draft, gets constructive feedback instantly in line with what the teacher expects, and may discuss that feedback with the AI. This is the writing feedback tool on MagicSchool, the K-12 platform that uses Claude.